# How Claude Science is organized

Claude Science is something you turn on inside Claude. It used to be a separate desktop app, and that standalone app has closed. Anyone who worked in the old app can bring their work into Claude at claude.ai/move-claude-science.

Inside Claude, Claude Science takes the form of a set of plugins. A plugin can bring two kinds of things. A *skill* is a set of instructions that Claude loads when a task calls for them. A *connector* lets Claude use an outside service.

The plugins come in two sets. **Claude Science: Research and analysis** holds the plugin that is itself named **Claude Science**. **Claude Science: Life sciences** holds the other twelve: Biomedical literature, Gene and protein lookup, Protein structure, Protein design, Small molecules, Human genetics, Cancer genomics, Gene regulation, Single cell, Pathways, Omics datasets, and Drug research.

The name "Claude Science" therefore refers both to the whole offering and to one plugin within it. That one plugin does six jobs:

- It runs code on your data.
- It finds and checks papers.
- It makes figures.
- It reads long PDFs.
- It downloads public datasets from Zenodo.
- It finds US federal funding opportunities on Grants.gov.

Some plugins look things up on public websites. To see which websites a given plugin uses, and the terms for its databases and software, open that plugin in **Plugins** or **Customize**. Your Claude sidebar shows one of those two names.